Diary studies are one of six methods that the user-research skill in Anthropic's Design plugin (knowledge-work-plugins repository) compares. The skill says they are best for understanding behavior over time. It pairs diary studies with a sample of 10-15 participants and a duration of 2-8 weeks.